**Q: We're on Claude Team and hooked up the Microsoft 365 connector a while back. I heard something about its write tools changing in December. What's happening, and does it hit us?**

Anthropic announced in the Claude changelog that, starting December 9, Microsoft 365 connector write tools that are off by default will gradually turn on, provided no admin has blocked them. They will come on with the "Always ask" setting. The change covers eligible Team and Enterprise organizations that first added the Microsoft 365 connector before November 9, so the date your organization first added it matters. Because the rollout is gradual, December 9 is the start date, and the tools may not turn on for your organization that same day.